Seeing `has_more`, `first_id`, and `last_id` in a Claude API list response signals that the endpoint does not use the `page` and `next_page` cursors. Such an endpoint is paged with the `after_id` and `before_id` query parameters instead. Because exact fields are defined per endpoint, check its reference page before writing the loop. This alternative scheme belongs to the Message Batches API, the Models API (`GET /v1/models`), and several endpoints of the Admin API.